**Is plugin data lost when an uninstall stops partway?**

*Q: `claude plugin uninstall` quit with `"formatter" was not uninstalled:`. I'm worried it got halfway and wiped the plugin's secrets already. Did it?*

No. The plugin is still installed, and its saved options, secrets, and data are intact.

During an uninstall, whether from that command or from **Uninstall** in the `/plugin` **Installed** tab, Claude Code removes the plugin's entry from the `enabledPlugins` setting and then reads that scope's settings files back. It stops if the plugin is still switched on there, or if it couldn't read or check a file that could switch the plugin on. Deleting saved data while a settings entry could re-enable the plugin would lose that data, so Claude Code halts first.

A message that continues with `installed_plugins.json` after the colon has a different cause.